**Getting structured data, not prose, from an image with LlamaIndex and Anthropic**

Some image tasks call for named, typed fields instead of a written description. In Python, the Claude Cookbook's LlamaIndex multi-modal notebook (March 8, 2024) handles this by bundling everything into a single object. The schema is a Pydantic class, the pictures are loaded as image documents, the instructions are a prompt template, and an `AnthropicMultiModal` instance is the LLM that reads the image. The class that holds all four together is `MultiModalLLMCompletionProgram`, and it is imported like this:

```python
from llama_index.core.program import MultiModalLLMCompletionProgram
```